A deputy secretary at a state agency is about to roll out an AI tool across several departments. The administrator wants common settings and a grip on each department's spending, while the security team and the official who signs off on systems want records they can work from.

Anthropic says the governance controls in Claude for Government are purpose-built for public sector agencies, and they serve both groups. Administrators can set configuration defaults, and they can allocate and control spending across departments. Security teams and authorizing officials get audit logs and documentation that supports the agency's ATO (authorization to operate) process. The documentation supports that process, which remains the agency's own.